A backend developer has years of packages piled into his system Python and fears that a new benchmark will break them. Partway through an install he also sees a block of red text and assumes the worst.

The τ-bench setup guide for Anthropic's Picking the Right Model workshop installs tau2-bench, Sierra's benchmark for agentic tool use, in a fresh virtualenv. An isolated environment keeps tau2's pinned dependencies from conflicting with whatever is in the global Python.

```bash
git clone https://github.com/sierra-research/tau2-bench
cd tau2-bench
python3 -m venv .venv
source .venv/bin/activate
pip install -e .
```

As for the red text, pip may print an `ERROR: pip's dependency resolver...` block about unrelated packages. The guide says to ignore it, with one condition: the install succeeded as long as the last line reads `Successfully installed ... tau2-1.0.0`.